Groups load fine. Roles load fine. Yet the last tab of a marina operator's internal Claude Enterprise overview, the one for enforced settings, comes back "Not Found" for all five linked organizations, using IDs taken straight from the organizations list.

Working directory calls don't prove access to everything. The Compliance API's effective organization settings endpoint, `GET /v1/compliance/organizations/{org_uuid}/settings`, is enabled for each parent organization separately from the rest of the Compliance API. A parent without access to it receives 404 Not Found.

That 404 is identical to the one for an unknown organization, an invalid UUID or an organization outside the parent's tree, so a single failure doesn't identify the cause. When every request returns 404, as it does for the marina operator, the step to take is to contact your Anthropic representative. A key missing `read:compliance_org_data` would produce 403 Forbidden instead.